The `research-start` skill in Anthropic's legal-clinic plugin adds regulatory and administrative sources to a student's research roadmap where they apply, with immigration singled out as the main case. It lists agency regulations in the CFR and agency guidance or policy manuals, which the skill notes are often more current than the regulations. For immigration matters it names the USCIS Policy Manual and BIA precedent decisions.